Starting from a repository URL, a target path and a GitHub token, a PHP developer has the three values that describe a repository mount in Claude Managed Agents (beta). They go under `url`, `mount_path` and `authorization_token`, all snake_case where a key has two words. The finished array is placed in the `resources` list given to `$client->beta->sessions->create`, and its type is `github_repository`.

```php
$repo = [
    'type' => 'github_repository',
    'url' => 'https://github.com/org/repo',
    'mount_path' => '/workspace/repo',
    'authorization_token' => 'ghp_your_github_token',
];
```